A session in Claude Managed Agents is one run of an agent. It pairs an agent (a configuration of model, prompt, tools, and guardrails) with an environment (the execution context), and it receives its own isolated sandbox instance. The session's full event history, sandbox state, and outputs are persisted server-side. As a result, long-running work can pause, resume cleanly, and be traced step by step after the fact. A team can define the agent and the environment once and run many sessions against that same configuration as its workload grows.